**Five mistaken beliefs about tool configuration on the Claude API**

These corrections concern two features. The MCP connector (beta) lets Claude call tools on a remote MCP server from the Messages API. The `input_examples` field is an array of sample inputs on a tool definition.

**"An MCP server name is just a label, so any text works."** A name with spaces or accented letters can produce a 400 on Claude Opus 5.6 and Claude Sonnet 5.6. The `name` in `mcp_servers` should be short and limited to ASCII letters, digits, hyphens and underscores.

**"Without `mcp-client-2026-09-15`, nothing helps when a server's tools change mid-conversation."** That beta pins the tool list on the Claude API and Claude Models on Google Cloud (Anthropic managed). On other platforms, multi-turn code sets `thinking.block_binding.prefix_mismatch_behavior: "drop_block"`, which discards the affected thinking blocks. The setting comes with beta `thinking-binding-controls-2026-08-01` and depends on the platform offering it.

**"The API always catches a bad example."** It usually answers with a 400, though not in every case. The check may be skipped when the schema contains `pattern`, for example. Developers should test each example against `input_schema` themselves.

**"Every tool type accepts examples."** Server tools do not support `input_examples`, and the computer use and browser use toolsets do not either. The field works for user-defined tools and for Anthropic-defined client tools.

**"Examples are free."** They are counted as prompt tokens. A sample with a few flat values adds about 100 tokens, while nested objects bring a sample to about 200.